**How a member submits their own skill or plugin to a Claude organization**

When an Owner wants everyone to have a skill or plugin that a member built, the member has one action to take. On Team and Enterprise plans of Claude, the author opens that skill or plugin and selects **Publish to org**. For example, an Owner who wants a lab member's Claude Science pipeline skill available to all asks that person to do this. If the organization requires review, the Owner then approves the resulting request.